The Tomba MCP Server, a Claude marketplace plugin that integrates with the Tomba.io API, offers three kinds of components: tools, resources, and prompts. Its listing says it has a variety of these and that they are meant to help users apply Tomba's capabilities. Three uses are named as the aim of that help, namely lead generation, email verification, and contact enrichment.